# Questions and Answers for New Zoom Plugin Contributors

**Which document sets the rules?**
CONTRIBUTING.md in `partner-built/zoom-plugin`, part of the GitHub repository anthropics/knowledge-work-plugins, gives the guidelines for the Zoom Developer Platform Agent Skills.

**Is a pull request the only way to help?**
It is one of three. A GitHub issue can report bugs, gaps or enhancement ideas, and the Zoom Developer Forum (devforum.zoom.us) takes feedback and improvement suggestions.

**What does the guide say Claude can do for a contributor?**
It names five tasks: searching docs, forums and GitHub for information; drafting initial skill content that follows templates; generating code snippets; checking consistency across skills; and ensuring that markdown is correct.

**How should a contributor prompt Claude?**
The guide offers four tips. Make the request specific, so that "write about RTMS" becomes "Create a use case for RTMS audio streaming to S3". Supply context by sharing relevant existing skills as examples. Iterate by reviewing drafts and asking for improvements. Always verify AI-generated content against official sources.

**How are local documents referenced?**
The plugin's required linking rules call for real markdown links with repository-relative paths. Machine-local absolute paths such as `/home/your-user/...` are not to be committed.

**Can a file name in backticks stand in for a link?**
It should not when the reference is meant to be counted in relationship graphs.

**What does a new markdown file need?**
At least one parent, index or `SKILL.md` file should link to every new `.md` file.